# Decision guide: questions to ask before modernizing legacy code

Anthropic's Code Modernization Playbook discusses the return on investment (ROI) of replacing legacy systems with modern ones. The questions below apply its claims to a team that is weighing such a project.

**Is the comparison counting only the early costs?** The playbook observes that modernization costs often arrive up front and are easy to see, whereas the returns compound over time. It spreads those returns over four dimensions: speed and scale of development, risk reduction, knowledge preservation and financial gains. An assessment that follows the playbook looks at all four.

**Could one failed component stop the business?** A single point of failure is a component whose failure takes down more than itself. The playbook says that these plague legacy systems, where one component failure could halt entire business operations for hours or days. High-availability architectures, it says, eliminate them.

**Is institutional knowledge held in the old code?** If so, the playbook describes using Claude Code, an agentic coding tool, to extract that knowledge from the legacy codebase, to create understandable documentation, and then to facilitate migration and Q&A through robust test suites. In the playbook's view this keeps the cycle from repeating, and it ensures that codebases and the critical systems running on them can move easily to more modern architectures.

**Does company valuation enter the decision?** The playbook cites the Harvard Business Review, which argues that modern architectures raise company valuations because they reduce technical risks.